**Q: Does paying for Claude Code per token with an API key mean nothing gets stored? I assumed API-key usage was zero-retention by nature.**

Using an API key isn't enough by itself. Claude Code with pay-as-you-go API keys is covered by zero data retention (ZDR) when the keys come from a Commercial organization and that organization has a Legacy ZDR arrangement for the Claude API. Your contract terms or your Anthropic account representative can confirm whether the arrangement is in place.

Coverage has limits even then. Productivity data, such as usage statistics, is exempt and may be retained if Claude Code metrics logging is enabled. Anthropic may also retain data where the law requires it or where its automated trust and safety systems have flagged it.